Every Friday a marketing manager fixes other people's files: a spreadsheet in the wrong blue, a slide with a stretched logo, a PDF that sounds too casual. Her company generates these documents through the Claude API, and she wants the house style applied from the start.

A custom skill, a package that teaches Claude your organization's standards, addresses this. The Brand Guidelines example in the Claude Cookbook tutorial "Building custom Skills for Claude" (October 15, 2025) applies consistent colors, fonts and layouts, ensures logo placement and usage, and maintains professional tone and messaging. It works across Excel, PowerPoint and PDF documents. Her developer can upload the example with the Python SDK:

```python
import os
from anthropic import Anthropic
from anthropic.lib import files_from_dir

client = Anthropic(api_key=os.getenv("ANTHROPIC_API_KEY"))

skill = client.skills.create(
    display_name="Corporate Brand Guidelines",
    files=files_from_dir("custom_skills/applying-brand-guidelines"),
)
```

The display name must be unique, because custom skills cannot share one.